Do you need to rewrite the prompt, pick the model again, or redeclare tools when tool execution moves from Anthropic's cloud environment to a self-hosted sandbox on your own machines? In Claude Managed Agents (beta), no. Those settings were never stored on the environment. They live in the agent definition, which is identical for either choice.